**The standard OpenTelemetry variables as on switch and address**

The standard OpenTelemetry environment variables do two jobs for a self-hosted Claude Managed Agents server. They start the recording of traces and metrics, which is off until then, and they name the only places where that data is sent. Metrics can also be exposed through a Prometheus endpoint. The server itself stores no traces or metrics and keeps no log files, so how long the log, traces, and metrics last is determined by your log pipeline, your collector, and your tracing backend.